**`output_config` in the Anthropic Python SDK**

The `output_config` argument of `client.messages.create` carries the JSON schema for structured outputs, the Claude API feature that makes a reply follow a schema. Inside it, `format` holds `"type": "json_schema"` and the schema itself under `"schema"`. Because the schema names the fields, the prompt can skip them. This example uses Claude Opus 5:

```python
import anthropic

client = anthropic.Anthropic()

TICKET_SCHEMA = {
    "type": "object",
    "properties": {
        "unit": {"type": "string"},
        "trade": {
            "type": "string",
            "enum": ["plumbing", "electrical", "heating", "other"],
        },
        "urgent": {"type": "boolean"},
        "summary": {"type": "string"},
    },
    "required": ["unit", "trade", "urgent", "summary"],
    "additionalProperties": False,
}


def ask_claude(message, max_tokens):
    return client.messages.create(
        model="claude-opus-5",
        max_tokens=max_tokens,
        messages=[{
            "role": "user",
            "content": f"Write a repair ticket for this message: {message}",
        }],
        output_config={
            "format": {"type": "json_schema", "schema": TICKET_SCHEMA}
        },
    )
```